`inline-tools-2026-09-15` allows a request to define a tool inside a message. Under preserved thinking, where a replayed `thinking` block requires the conversation before it to be unchanged, this is an append-only form: the definition is added rather than edited into what was already sent. The beta is documented for four platforms, namely the Claude API, Claude Platform on AWS, Claude Models on Google Cloud (Anthropic managed) and Microsoft Foundry.